A mobile developer at a language-tutoring startup reads the documentation for a video call feature, writes the code exactly as described, and finds that the app behaves differently. She wonders how the docs and the library can disagree.

The Version Drift troubleshooting page for the Flutter Zoom Video SDK names a possible cause. That page belongs to the partner-built Zoom plugin for Claude in the GitHub repository anthropics/knowledge-work-plugins, and it warns: "Flutter wrapper, native SDKs, and docs can drift independently."

Three things are involved: the Flutter wrapper, the native SDKs, and the documentation. Each can change without the others changing with it. For the developer, this means the docs may not match the wrapper or the native SDKs in her project. The same page supplies an upgrade checklist, beginning with a comparison of the wrapper's version metadata and changelog against the actual package content.